Plain-text credentials in PostgreSQL are the result of starting a self-hosted Claude Managed Agents server with no `store.credentials_encryption_key`, so the server does this only when explicitly allowed. Some deployments can't skip the key at all: Docker Compose stacks, servers with `git.allowed_hostnames` set, servers that hold OAuth credentials without a secret manager, and any server whose database once had a key. For other deployments on `store.backend: postgres`, the permission is granted by changing `store.allow_unencrypted_credentials` (`CMA_STORE__ALLOW_UNENCRYPTED_CREDENTIALS`) from its default `false` to `true`.